Fallback handling for old Zoom Phone payload fields is meant to last only as long as the migration does. While it remains in place, any appearance of the fallback fields `call_logs` or `call_path` should be logged explicitly, and after the migration has finished the fallback path should be taken out. Both recommendations come from the operational notes that close "Phone API Service Pattern (Migration-Safe)", an example in the Zoom plugin within Anthropic's knowledge-work-plugins GitHub repository.